**Asking Claude which repositories a cloud session can add**

In a cloud session you can ask Claude which repositories are available to add. The answer was widened on December 1, 2026: provided you had connected your account there first, it could contain repositories from GitHub Enterprise Server. The improvement was listed for Claude Code on the web in the release notes of Claude Code version 2.1.334.